**I couldn't get to Code with Claude in San Francisco, and I'd still really like to see the sessions. Did Anthropic put any of them online afterward, and where would I look?**

Yes. Once Code with Claude San Francisco ended, Anthropic made 19 recordings of the talks from the May 6, 2026 event available on the event page at claude.com/code-with-claude/san-francisco. The page asks viewers to pick a track and then watch the talks in it. Among the 19 videos are the opening keynote, "What's new in Claude Code," and the live coding session with Boris Cherny and Jarred Sumner.